You open your Linked billing app in the Claude Console after submitting it and the **Test users** list is gone. That's expected when Anthropic has approved the app: the Console hides the list, although the test users' connections stay. **Who can link** now shows **Any Claude user**, and the app is live with the status **Active**. A rejected submission looks different. It leaves you unable to publish the app again on your own, and its status is **Not approved**. Linked billing is part of the Claude Platform OAuth beta.